Every Monday morning, a bookstore chain wants an agent to summarize last week's sales and suggest reorders. The developer currently keeps a small server alive whose only job is to fire a cron script that starts the agent.

Scheduled deployments in Claude Managed Agents (beta) run an agent on a recurring cron schedule, which makes that server unnecessary. The developer creates a deployment for the weekly job and follows its executions through deployment runs.

Deployments come with controls that suit unattended work. They can be paused, for example while the stores are closed for a holiday, and they also have auto-pause. Deployment budgets are available for capping spend.

In the SDK, the calls live under `client.beta.deployments.*` and `client.beta.deployment_runs.*`, and the SDK sets the `managed-agents-2026-04-01` beta header on both automatically.